A server error from `POST /v1/organizations/plugins/{plugin_id}/versions` in the Claude Enterprise Plugins API can leave a new plugin version behind. With a `503` carrying `registration_pending`, the version is in storage and its registration is unfinished. With every other `5xx`, storage may or may not have happened. Working out whether such an upload landed depends on a value captured ahead of time, so a pipeline reads and saves the plugin's `latest_version_id` before it sends the files.